**Q: Fever Event Discovery: can I narrow things down by cost, or by what's nearby?**

Yes to both. The Claude marketplace listing for Fever Event Discovery says it can filter events by popularity, price, rating or proximity. Price is the filter that matches a question about cost, and proximity is the one that matches a question about what is close. The remaining two filters, popularity and rating, concern how popular an event is and how it has been rated. These four filters are listed separately from the search options, which the listing gives as city, date, location or keyword.